Installers at a solar company post site updates in a team chat, and an integration copies each one, word for word, into the project agent's conversation as a new `user` message. One says, "Output test good." The real remote test is still going through async tools on the Claude Messages API and so far has only a `tool_result` with `status: "running"`.

The agent runs on `claude-opus-5-6`. While a call is running, Claude sometimes treats outside text in a `user` message as that call's result. When the application relays such text, its code should say where the text came from, for example that it is a chat post from an installer, and shouldn't send it as a `user` message on its own. The installer's payment still can't depend on Claude's reading: the payment function checks the test in the company's own records.